**claude.ai Projects and Claude Tag**

Projects in claude.ai are separate from Claude Tag. When Claude works in Slack, it doesn't read a Project's instructions or knowledge, and there is no way to point a channel at a Project. Standing guidance for a channel belongs in that channel's custom instructions, which Claude reads in every session there and which outrank the facts saved in channel memory.